**Root-cause categorization after a stall**

Root-cause categorization sorts the remaining failures of an eval into buckets by why they failed, such as an artifact gap, grader disagreement, or a harness or infrastructure problem. In `/claude-api hillclimb`, it comes before any further content round once the loop has likely plateaued. The sign is several consecutive rounds in which the Claude-powered app's score has not moved outside noise: point estimates drift while their intervals overlap. That sign holds even when the numbers appear to be climbing.